**Viewing a configured hook with one Enter in Claude Code**

Inspecting a hook in Claude Code once needed three presses of Enter; since the release of September 30, 2026, it needs one. The shorter path comes from the first screen, which shows every hook you have configured in one list organized by event. Version 2.1.286 made this change to the `/hooks` command.